Worried about a typo in hand-edited JSON, the developer of a warehouse inventory chatbot wonders when a mistake in his AWS KMS key policy would come to light. His chatbot runs on Claude Platform on AWS, and the key is about to protect its workspace.

With customer-managed encryption keys (CMEK), the attach step includes a check. Attaching the key to the workspace makes one encrypt call and one decrypt call with it, so a key policy problem shows up at that moment, for example as a KMS access error. If he sees that error in the Claude Console, the policy is worth rereading. It should grant `aws-external-anthropic.amazonaws.com` access, carry the ID of the AWS account hosting the organization, and include the workspace in any list it has. A successful attach displays **Workspace settings updated.** and can't be reversed.